**Five setters on `BetaManagedAgentsMcpOAuthRefreshParams.builder()`**

`BetaManagedAgentsMcpOAuthRefreshParams.builder()` collects the token-refresh settings for a new OAuth credential in a Claude Managed Agents vault (beta), where MCP server credentials are kept. Anthropic's Java SDK example calls five setters: `tokenEndpoint`, `clientId`, `scope`, `refreshToken` and `clientSecretPostTokenEndpointAuth`. The scope is one string with spaces between entries, and the last setter receives the client secret.

```java
var refresh = BetaManagedAgentsMcpOAuthRefreshParams.builder()
    .tokenEndpoint("https://slack.com/api/oauth.v2.access")
    .clientId("1234567890.0987654321")
    .scope("channels:read chat:write")
    .refreshToken("xoxe-1-...")
    .clientSecretPostTokenEndpointAuth("abc123...")
    .build();
```